`anthropic-version` and `anthropic-beta` are the two optional headers accepted by Get Session Thread (Amazon Bedrock), the beta Managed Agents endpoint of the Claude API that retrieves one thread of a session. `anthropic-version` is a string, while `anthropic-beta` is an array of AnthropicBeta values. An example curl request sets them like this:

```bash
-H 'anthropic-version: 2026-10-21' \
-H 'anthropic-beta: managed-agents-2026-04-01' \
```